Writing a small shell helper for his startup, Oskar wants the shortest possible request body for toggling activity recording in the company's Claude organization. He also needs to know what shape to parse when the answer comes back.

The Claude API's Update Compliance Settings endpoint, `POST /v1/organizations/compliance_settings`, accepts the `state` body parameter (type `ComplianceSettingsStateParam`) in two styles. The object form is `{"type": "enabled"}` or `{"type": "disabled"}`. The string shorthand is simply `"enabled"` or `"disabled"`. These two bodies both turn on the Compliance API:

```json
{"state": {"type": "enabled"}}
```

```json
{"state": "enabled"}
```

The response does not mirror the style of the request. It always returns the canonical object form, so Oskar's parser should read `state.type` and should not expect a bare string, even when he sent the shorthand.